A newsletter drafting tool sometimes gets half a paragraph from Claude followed by a refusal. The developer has several ways to retry on another model and tries them in no fixed sequence. Which should come first?

Fallback credit, in beta on Claude Platform under the header `fallback-credit-2026-07-01`, has a set recovery order. The credit token that can come with a refusal gets the retry billed at cache read prices. Move down the list only when the API rejects an attempt with a 400 error:

1. Continue the partial response, sending the token.
2. Resend the original request, still sending the token.
3. Resend the original request with no token.

The first two keep the credit in play, while the third gives it up and pays the normal price. Leave out step 1 when `fallback_has_prefill_claim` is `false`, and step 3 when server tools have run.